**I'm doing a security review of Claude Tag. What exactly sits on Anthropic's side once we pair a Slack workspace?**

Claude Tag stores eight kinds of data for each paired workspace:

- Session transcripts, each recording the work in one thread, channel, or direct message
- Memory, the notes Claude saves
- Routines, meaning scheduled and run-once tasks, with their instructions and run history
- Workspace and channel scopes, with custom instructions, the version setting, and the bundles and access applied there
- Bundles, connectors, and credentials
- Account links between members' Slack and Claude accounts, with the tokens those links use
- Published artifacts, which are pages a session published to claude.ai
- The installation credential, the token the Claude app uses to read and post in your Slack workspace